**Q: I prefer the full eval report viewer from the claude-api skill to the lite one. What do I copy into my repo, and why can't I find it on this machine?**

The full viewer is made of two parts, `build-report.mjs` and its `lib/` directory, which together come to about 1 MB. Both belong in the copy, and they sit in the skill's `shared/evals/report` directory when they are available.

They are not always on disk, which would explain your search coming up empty. You can add the full viewer to a committed `/claude-api build-eval` eval directory only when it is present. If it's missing, copy `build-report-lite.mjs` instead. That lite builder is 15 KB, has no dependencies and also generates `report.html` from `.claude/hillclimb/<flow>/`.